**Where's the full doc index for v2 of the MCP TypeScript SDK? Markdown preferred.**

The index is at `https://ts.sdk.modelcontextprotocol.io/v2/llms.txt`. That address comes from the Node/TypeScript SDK v2 guide in the mcp-builder skill of Anthropic's anthropics/skills repository, which names it as the full v2 documentation index. Markdown is available too: according to the same guide, every documentation page is also served as markdown at its `.md` URL. Version 2 of the SDK is the one published as `@modelcontextprotocol/server`, while v1 is the package `@modelcontextprotocol/sdk`, so this index is the one to use for a server built on the newer package.